# Vault activities in the Claude Compliance API feed

The Claude Compliance API lists an organization's compliance activities at `GET /v1/compliance/activities`. Several activity types concern vaults, which are workspace-scoped containers on the API platform that store the credentials agents use to access external tools. Vault IDs look like "vlt_01HX...", and credential IDs look like "vcrd_01HX...".

Two types describe changes to settings. When a vault's own settings are updated, the feed records `platform_vault_updated` with the `vault_id`. When the settings of one credential are updated, it records `platform_vault_credential_updated` with both `credential_id` and `vault_id`. Each may include an `updated_fields` array of setting names. For a vault, examples are "display_name" and "metadata". For a credential, examples are "display_name", "metadata" and "auth". In both cases the values are not recorded, so the feed shows which settings were in the update and not what they became.

Two other types describe permanent deletion. A single credential's deletion appears as `platform_vault_credential_deleted`, where `credential_id` names the deleted credential, `vault_id` names the vault it belonged to, and `workspace_id` is optional. The deletion of a whole vault appears as `platform_vault_deleted`. That event reaches further than the vault itself, because the credentials stored in the vault were deleted with it.

All four objects share a common frame with the platform's webhook endpoint and workspace activities. Each has an `actor`, which is an APIActor, a UserActor, an UnauthenticatedUserActor or one of 9 more actor types. The fields `type`, `id`, `created_at`, `organization_id` and `organization_uuid` are all optional.